Docker Engine 28.3.3 or later is the version to run with the Docker Compose stack for self-hosted Claude Managed Agents. The stack publishes port 8400 on `127.0.0.1`, the Docker host's loopback address, and some earlier Docker Engine releases let machines on the host's local network reach a port published there. If you want port 8400 published on a different address, set `CMA_PUBLISH_ADDRESS` in the `.env` file.